A partner receives an argument drafted with Claude and asks two things: what standard was it written to, and can it go out as it stands? The brief-section-drafter skill, from the litigation-legal plugin in Anthropic's claude-for-legal GitHub repository, states its standard in four parts. A good brief section is consistent with the case theory, cited to the record, written in house style, and checkable. The partner can read the text against those four tests. On the second question the skill is explicit that it produces the first draft, with "emphasis on *draft*", and it assigns the next step in two words: "Partner edits." The text is a starting point for the partner's editing, not a finished filing.